Collibra's MCP server, available as the Collibra plugin in the Claude marketplace, has four lineage tools: `get_lineage_upstream`, `get_lineage_downstream`, `get_lineage_entity` and `get_lineage_transformation`. The server connects AI assistants to an enterprise data intelligence platform, and its listing says that users can explore technical lineage in both the upstream and the downstream direction.